**`PermissionMode` (TypeScript Agent SDK)**

`PermissionMode` is the TypeScript Agent SDK type that controls tool execution. It is a union of six strings. The `"bypassPermissions"` value skips most permission checks rather than all of them, and some controls still apply in that mode.

```typescript
type PermissionMode =
 | "default" // Standard permission behavior
 | "acceptEdits" // Auto-accept file edits
 | "bypassPermissions" // Bypass most permission checks
 | "plan" // Planning mode - Claude explores and plans
 | "dontAsk" // Deny calls that would otherwise prompt
 | "auto"; // A model classifier reviews actions such as shell commands and network requests
```